**Worked Example: A Truck Photo in Wedia's DAM Platform**

Wedia Group integrated Claude into its digital asset management (DAM) platform, software for organizing and searching visual content, to analyze and describe uploaded images automatically. This example follows one photograph from an automotive client, using the behavior described in Anthropic's Wedia Group case study.

**Step 1: Upload and click.** A user at a truck manufacturer uploads a photo and clicks once to generate metadata. Olivier Grenet, Wedia's CTO and co-founder, described the moment: "An image passes through Claude's Vision model with the click of one small, magnificent button and brings back a lot of information."

**Step 2: General description.** The metadata that comes back includes a caption, object detection (identifying what appears in the picture), a scene description and other attributes.

**Step 3: Domain detail.** A label that says only "truck" is of little use to a company that builds trucks. On Wedia's platform, Claude goes further for automotive clients and specifies the model, color, features and positioning. According to Grenet, these customers were already aware that their images contained trucks, and what interested them were details like models, colors and positioning.

**Step 4: Translation.** The system can translate the caption and metadata into multiple languages automatically, and it can generate image descriptions in over 20 languages. These multilingual capabilities were a key factor for Wedia, since they better serve its multinational enterprise clients.

**Step 5: Retrieval.** Later, a colleague searches for the photo. After Wedia integrated Claude, its clients reported a 70% improvement in their ability to quickly find relevant images.